**How to Follow and Join the MCP Server Card Work**

The Server Card Working Group is the Model Context Protocol (MCP) group that defines Server Cards, standardized documents for discovering MCP servers. These steps lead to its materials and its people.

1. **Read the proposal.** SEP-2127, "MCP Server Cards", is pull request 2127 in `modelcontextprotocol/modelcontextprotocol`, and @dsp-ant champions it. The charter dated 2026-03-26 listed it as Draft, with a target of end of March. That charter also targeted a reference implementation in Tier-1 SDKs for end of April, with the champion still to be determined.

2. **Open the experimental repository.** The extension lives on GitHub at `modelcontextprotocol/experimental-ext-server-card`.

3. **Join the conversation.** The Discord channel is #server-card-wg.

4. **Attend a Working Session.** It takes place weekly, runs 60 minutes, and is meant for technical discussion and proposal review.

5. **Learn who is involved.** David Soria Parra of Anthropic (@dsp-ant) and Sam Morrow Drums of GitHub (@SamMorrowDrums) are the WG Leads, each serving a 6-month term that ends Aug 14, 2026. Tadas Antanavicius (@tadasant) is listed as a WG Member.

6. **Direct each request to the right decision maker.** Meeting logistics and scheduling are up to the leads alone, and so is the prioritization of proposals within the group. The leads also triage and close in-scope SEPs (MCP specification proposals) autonomously, though they must document their rationale. A question of technical design within scope is different, since it is settled by consensus of the working group rather than by the leads.

7. **Know who approves membership.** The authority to approve a WG Member belongs to WG Member sponsors.